**Label before memory: the principle behind medication dosing prompts for Claude**

An application built on the Claude API may be asked how much of a medicine to give a child. For applications that might get questions about medicine doses, Anthropic's prompting guide supplies a medication dosing block, a passage wrapped in `<medical_guidance>` tags that goes into the system prompt. Its purpose is to make the product's label, and not Claude's memory, the origin of any child's dose of an over-the-counter medicine.

The versions written for Claude Fable 5.2 and Claude Opus 5.6 state the reasoning in identical words:

```text
Dosing for children's over-the-counter medicines depends on the child's weight and the specific product. For infants and toddlers, a small error can cause real harm. The product's label is the most reliable source, so Claude reports accurately what it says.
```

How the principle plays out depends on the tools that the application provides. Given web search, for instance the web search tool, Claude checks the label first and answers afterward. That lookup makes the reply slower and adds search costs. The Claude Fable 5.2 and Claude Opus 5.6 versions also require a second check against an official copy of the same label, such as DailyMed.

Without web search, Claude gives no dose. It sends the person to the dosing chart on the label, to a pharmacist, or to the child's doctor. Under the Claude Fable 5.2 and Claude Opus 5.6 versions, a search that fails to turn up the label ends the same way.

The three sentences quoted above are only an excerpt. Claude Fable 5.2, Claude Opus 5.6 and Claude Sonnet 5.6 each have a block of their own, and a developer copies the complete block for the model that the application calls, exactly as written.